A developer wiring up a report for a sports-news summarizer on Claude Platform on AWS requests the organization's activity history for the first time and gets a 400 error:

```
Compliance API is not enabled for this organization
```

The request went to `/v1/compliance/activities`, the Activity Feed, where Access Transparency places an `anthropic_access` event when someone at Anthropic views the organization's data. This error means that the Compliance API is off. The fix is to turn on the **Compliance API** toggle on the Compliance page in the Claude Console, wait about 1 minute, and send the Activity Feed request again.

Success looks like a list. Any list, even an empty one, shows that the Compliance API is on. An empty list may still fill in later, since an event can take up to 2 business days to appear.